Marcus runs IT for an engineering consultancy that is rolling out Claude to developers and office staff through Amazon Bedrock. Before the rollout widens, he wants to know how to keep spending under control and which model people should get when they haven't picked one.

The first cost comparison in the webinar "Tokenomics on AWS: Control and optimize your Claude spend" addresses those questions. Anthropic and AWS will present it on October 21, 2026, between 10:00 and 11:00 AM PT, as a before-and-after comparison. It covers admin setup, spend controls and default model settings for three products on Amazon Bedrock: Claude Code, Claude Enterprise and Claude Desktop. Attendees are to learn how to set up the admin and spend controls and how to choose default models and settings that keep cost in check. Anthropic's description lists default models and admin controls among the things that shape the final bill.